**Q: Our regression suite is all easy prompts that earlier models already pass. Will it tell us what Claude Fable 5 is worth?**

Only partly. Claude Fable 5 performs reliably on straightforward tasks, but testing it on simpler workloads alone tends to undersell its capability range. A suite that earlier models already pass leaves little room to show a difference.

The teams seeing the best outcomes apply Claude Fable 5 to their hardest unsolved problems. It takes on work that was too complex, too long-running, or too ambiguous for prior models, so those are the cases to add. Look through the projects you set aside because earlier models could not finish them, and include several in the evaluation next to the easy prompts.